`claude-fable-5-1` and `claude-mythos-5-1` are the Claude API model IDs for Claude Fable 5.1 and Claude Mythos 5.1, the previous versions of those two model lines. Both are still served. For new work, the preferred models are the 5.2 versions: `claude-fable-5-2` over Fable 5.1 and `claude-mythos-5-2` over Mythos 5.1. Claude Mythos 5.2 is restricted to verified organizations.